**Q: What do I do about this Claude Code message?**

```text
Remote Control stopped — the app running this session is signed out of Claude. Sign in there, then turn Remote Control back on
```

The "app" in that line is whatever hosts your Claude Code session, either the Claude desktop app or an IDE, and it is signed out of Claude. A hosted session gets its login token from that app. Claude Code asked it for a new token after claude.ai rejected the old one, and the app answered that it was signed out. Recovery takes two steps, both inside the app: sign in to it again, then turn Remote Control back on. The local session continues without Remote Control in the meantime.